**Users pick the Claude model in our app at runtime. I'd like to know ahead of time whether their choice can call tools from code, without firing a test request. Is there a lookup?**

Yes, through the Models API. Read the chosen model's `capabilities.code_execution.supported` value, which tells you before you send a request whether that model supports programmatic tool calling (Claude invoking your tools from code in a code execution container).

This check is more dependable than seeing whether the tool version is accepted. Claude Haiku 4.5 takes `code_execution_20260120` and later versions but doesn't support programmatic tool calling, so acceptance of the version string proves nothing about the feature.